Scripts on a university lab's self-hosted worker can use the machine's cloud credentials, and the developer cannot change that. A principal investigator must approve each reagent order that the Claude Managed Agents (beta) agent places through a custom tool.

The Python reference custom tool loop accepts the first processed `user.tool_confirmation` for a call, whoever sent it. A script with an API key, a Claude API access token or a self-hosted worker's cloud credentials could therefore approve its own order. Keeping these out of reach is the first choice. Where that is impossible, the client records the user's answer before sending it, and runs an `ask` call (one needing approval) only if that record allows it:

```python
approved = await approved_by_user(call.name, call.input)
save_decision(call.id, approved)  # developer-written
await send({"type": "user.tool_confirmation", "tool_use_id": call.id,
            "result": "allow" if approved else "deny"})
```

Here `send` is the loop's retrying helper.